When estimating session cost for an agent built on Claude Fable 5.2, look at how often work gets handed off. That frequency is shaped by the harness around the model and by the tasks it's given. Prompts that invite delegation, in an agentic coding product, lead Claude Fable 5.2 to delegate readily. The handed-off work can be a large part of the session's cost, and it's performed by subagents.